**Q: A colleague told me Zoom caps requests at 10 per second for each user and 100 per second for the whole app. Has he got that right? We keep seeing "Rate limit exceeded" from our Team Chat bot.**

He has, going by the Team Chat troubleshooting guide in the partner-built Zoom plugin from the anthropics/knowledge-work-plugins repository. It lists Zoom's limits as 10 requests per second per user and 100 requests per second per app, and going over them produces the "Rate limit exceeded" error.

The guide's suggested solution is exponential backoff, which means retrying after a status 429 error with a wait that doubles on each attempt.